# Self-test: predict what the memory sync does

Each problem concerns a Claude Managed Agents (beta) session in a self-hosted sandbox, served by a Python `EnvironmentWorker` with `memory_sync_interval` at its 15-second default. A sync is the exchange between the memory store and its local directory.

**1. Forty seconds pass during the session without a tool call. How many regular syncs run?**
None. The interval is a minimum spacing, and the worker consults it only after a call to a tool that executes in the sandbox.

**2. The agent then uses `bash` on a file in the working directory, far from any memory. Does a sync follow?**
Yes. The interval has elapsed, and the triggering call does not have to involve memory. The sync writes the store's changed memories to disk and uploads files that the agent modified.

**3. The session goes idle just after another session updated the store. Does the update arrive?**
No. At idle an SDK worker pushes changed files immediately, but it performs no downloads and no deletions. Without further tool calls, the next sync is the final one.

**4. Session A edits a memory. Can you promise that running session B sees it within 30 seconds?**
No. A must sync and B must sync as well, and each depends on its own tool calls, so the delay has no fixed length.

**5. Would `memory_sync_interval=2` shorten the wait?**
That value is below the 5-second minimum. A setting of 5 narrows the window in which B reads stale memories, and the cost is a larger number of memory store requests.